**Troubleshooting: Claude API and cloud platform calls that do not behave as expected**

**One capability fails on Claude Platform on AWS while others succeed.**
Look at the IAM (AWS Identity and Access Management) policy. Permissions are per capability: each requires specific IAM actions. Confirm that the policy includes the action names for the failing capability and the right resource ARNs (Amazon Resource Names).

**A feature does not work on Claude Models on Google Cloud (Anthropic managed).**
First confirm that the code uses `AnthropicGoogleCloud`, the SDK client for this offering. Then consult its list of unsupported features, because not everything is available there.

**A batch was submitted, but the program has no results.**
Submitting is only half of batch processing on the Claude API. After requests go to the batch API endpoints, the program has to poll for the results. Check that the polling step exists and runs.

**A query to Claude Platform's Usage and Cost Analytics API does not work.**
Three things are worth inspecting. The API uses a beta header, so verify that the request carries it. The date range is subject to a limit, so a long reporting period may exceed it. Time buckets, the intervals that group the data, have limits too.

**An analytics report shows the wrong slice of data.**
Make sure the call goes to the intended endpoint, since the Usage and Cost Analytics API provides both usage and cost endpoints. Then review the dimensions and filters in the request.